**One screen for many Claude Code sessions**

When several Claude Code conversations are running in the background, you need one place to start new ones and to see which are still working, which are waiting on you, and which have finished. The shell command for that is:

```bash
claude agents
```

The screen it opens is called agent view. Expect the layout and key bindings to shift over time, because Anthropic offers agent view as a research preview.